# Worked example: tracing the Anthropic Rust SDK's credential choice

One Rust program calls the builder's `build` method in five situations. Unless noted, no credential or authentication header is configured in code or in `ANTHROPIC_CUSTOM_HEADERS`.

**Case A.** The environment contains only these:

```sh
export ANTHROPIC_FEDERATION_RULE_ID="<rule id>"
export ANTHROPIC_ORGANIZATION_ID="<organization id>"
export ANTHROPIC_IDENTITY_TOKEN="<token>"
```

No API key or auth token is set, so the search runs. `ANTHROPIC_PROFILE` is absent, and step 2, the workload identity, matches. The absence of `ANTHROPIC_SERVICE_ACCOUNT_ID` and `ANTHROPIC_WORKSPACE_ID` does not matter, since they are optional.

**Case B.** Case A plus `ANTHROPIC_WORKSPACE_ID`. The workload identity is still chosen, and the workspace ID is now sent. A service account ID would be sent in the same way if it were set.

**Case C.** Case A without `ANTHROPIC_ORGANIZATION_ID`, on a machine that has an active profile. Step 2 no longer qualifies, so the search reaches its last step and uses the active profile.

**Case D.** Case A plus `ANTHROPIC_AUTH_TOKEN`. The search requires both `ANTHROPIC_API_KEY` and `ANTHROPIC_AUTH_TOKEN` to be unset, so it is not used, and the workload identity variables do not select a credential.

**Case E.** Case A, but the program sets a credential on the builder. That skips the search, so none of the three sources (named profile, workload identity, active profile) is consulted.